**Q: I want to check converted output with `jsonschema`. Where in the instrument-data-to-allotrope skill are the schema URLs, and what other reference docs are there?**

The schema URLs are in `references/asm_schema_overview.md`, the skill's structure reference for the Allotrope Simple Model (ASM). The instrument-data-to-allotrope skill, from the bio-research plugin in Anthropic's knowledge-work-plugins repository, says to validate output against Allotrope schemas when they are available:

```python
import jsonschema
# Schema URLs in references/asm_schema_overview.md
```

The `references/` folder also includes three other documents. `supported_instruments.md` is the full instrument list with Vendor enums, `field_classification_guide.md` explains where to put different field types, and `flattening_guide.md` describes how flattening works.